Two brothers who maintain a campground reservation site disagree about their new campsite-suggestion agent. One wants the configuration request itself in their repository, and the other only wants the site to start conversations with the agent they already built. The Claude Console serves both for Claude Managed Agents (beta, header `managed-agents-2026-04-01`). During configuration, Console displays the equivalent API request, which the first brother can copy into code once he is satisfied with the setup. The second route is to copy the working agent's ID and the environment ID from Console and reference them when creating sessions, as in this Python SDK call with example IDs:

```python
session = client.beta.sessions.create(
    agent="agent_01J8XkN5uT3vHpLqRfWdY2",
    environment_id="env_01K2mPsT7hNwR4jXuLvCqD8",
    title="My first session",
)
```

Managed Agents is available on the Claude API and Claude Platform on AWS.